Five of six workers at a car dealership group have switched to a new credential. The sixth is busy with a long trade-in valuation, and the developer is tempted to cancel the old credential now.

Wait for the sixth. In self-hosted Claude Managed Agents, a worker still using a revoked environment key gets a `401` error and gives up the session it was serving. Once no worker uses the old key, find its ID by running `list-keys` of the admin CLI, `cma-server-admin`, with the same `-base-url`, `-env` and `-key-file` flags. Pass that ID as `-key-id`:

```bash
echo "$ANTHROPIC_API_KEY" | ./cma-server-admin revoke-key \
  -base-url http://127.0.0.1:8400 -env env_01595EKxaaTTGwwY3kyXdtbs \
  -key-id etok_01AbCdEfGhIjKlMnOpQrStUv -key-file -
```

`ANTHROPIC_API_KEY` holds the server API key, and the localhost address needs the port-forward running.